`_state.json` is the state file of the `/claude-api hillclimb` loop, the workflow that improves a Claude-powered app by running a fixed eval, changing the codebase and running again. In the record-and-report phase that follows each round, the file receives the new round number. Its `best` field is conditional: it changes only when the round's test score beats the best recorded so far. A round that ties or falls short advances the round number and leaves `best` as it was.